**Q: Quick one. Expired file on a Claude Files API download: 400 like the rest?**

No, it's a 404. When you call Download File (`GET /v1/files/{file_id}/content`) in the Claude API's beta Files API, the error code `file_expired` is returned with HTTP status 404. Of the six codes specific to this endpoint, it alone uses 404. The other five, including `file_not_downloadable` and `organization_on_hold`, use 400.

To confirm that expiry is the cause, look for `file_expired` in the `error.details.error_code` field of the response body. The endpoint can also return the Claude API's general HTTP errors, so checking that field is more reliable than checking the status only.